A sandboxed, scrollable iframe is what a reader of a hillclimb `report.html` sees when an artifact's `Attachment.kind` is `html` (claude-api skill, state schema v2). A scrollable embed that uses the browser's native viewer corresponds to `pdf`. Pictures drawn inline come from `image` or `svg`, and content inside a `<pre>` element comes from `json`, `text` or `code`. This attachment gets the iframe:

```json
{ "kind": "html", "ref": "inputs/landing.html" }
```